**`"updates"` compared with `"omitted"`**

`"updates"` was added in beta on September 1, 2026 as a third value of `thinking.display`, behind the `thinking-display-updates-2026-08-18` header. It matches `"omitted"` in one respect: reasoning comes back with an empty `thinking` field. In addition, it returns as text the short progress updates that Claude Fable 5.1, Claude Mythos 5.1, and Claude Fable 5 write between tool calls, with at most one `thinking` block before a tool call.